**Q: Quick check: someone who manages Identity & Access in Claude Enterprise could grant their own role Owner-level admin permissions?**

Yes. Anyone who manages Identity & Access can turn on Owner access, and that includes turning it on for their own role. Owner access is the beta setting, announced by Anthropic on October 20, 2026, that gives a custom role an Owner's full admin permissions while the role still governs models, connectors, and features. Because holders of the Identity & Access permission can enable it for themselves, Anthropic advises keeping that permission to people you trust with it. Even when enabled this way, Owner access doesn't cover what only the Primary Owner can do.